# Porting notes: rewriting a federated Azure Container Apps service out of Python

Suppose a Container Apps service reaches the Claude API through Workload Identity Federation and is being rewritten from Python into another language.

**What stays the same.** The runtime flow does not change: fetch a Microsoft Entra ID token for the managed identity, exchange it at `POST /v1/oauth/token`, and call Claude with the access token that comes back. The Anthropic SDK runs the exchange and refresh loop once the identity token option is supplied. Where that option takes a token provider, the SDK invokes it anew for every refresh.

**What gets renamed.** The option differs by SDK:

| SDK language | Option |
| --- | --- |
| Python | `identity_token_provider` |
| TypeScript | `identityTokenProvider` |
| Go | `option.WithFederationTokenProvider()` |
| Java | `IdentityTokenConfig` |
| C# | `IdentityTokenProvider` |
| PHP | `identityProvider` |
| Rust | `.identity_token()` |

**What gets rewritten.** The token fetch has to be reimplemented. On Container Apps, as on App Service and Functions, it is an HTTP GET:

- URL: the value of the `IDENTITY_ENDPOINT` environment variable
- Header: `X-IDENTITY-HEADER`, set to the value of `IDENTITY_HEADER`
- Parameters: `api-version=2019-08-01` and `resource=api://<APP_ID>`, plus `client_id=<IDENTITY_CLIENT_ID>` when several user-assigned identities are attached
- Result: the `access_token` field of the JSON response

`<APP_ID>` is the client ID of the app registration that represents the Claude API audience in the tenant.

**When the rewrite can be skipped.** A service that already uses the Azure Identity client library can take its token from `DefaultAzureCredential` with the scope `api://<APP_ID>/.default` and supply it to the option in the table. The library works out the correct endpoint on every Azure platform, which includes AKS with Entra Workload Identity.